The earnings-analysis skill in Anthropic's earnings-reviewer plugin includes an example beat write-up whose figures are samples that show the format. It opens with a bold headline naming the size of the beat and its driver. A paragraph follows that quantifies the variance in dollars and percent against both the analyst's own estimate and consensus, compares driver growth with estimates, and cites management's explanation. The example begins:

```
■ **Revenue Beat by 3% Driven by Strong DTC Performance**

Revenue of $13.5B exceeded our estimate of $13.1B by $400M (3%) and consensus
of $13.2B by $300M (2%).
```